A small team of senior site reliability engineers needs fewer Claude Code restrictions than the rest of the company. The organization's Owner, Elena, is about to create a custom group for them in the admin console, then wonders what stops someone else from joining it to get the relaxed rules.

Her concern points to the right choice. With group configurations in Claude Code server-managed settings, a configuration that loosens policy should be attached to a group that the identity provider syncs through SCIM, so that no one can add themselves to it in the admin console.

Elena opens **Organization settings > Claude Code > Managed settings** on claude.ai, clicks **Add configuration**, picks the synced reliability group, chooses a starting point, edits it and saves. Group configurations are an Enterprise plan feature and aren't available yet for organizations with HIPAA enabled.